**Why members can end up with no Claude mobile app**

An owner may choose Block unmanaged apps under the Mobile app restriction setting and find that members have no mobile app left for their work account. That option blocks Claude for iOS and Claude for Android and lets only one app through, which must be set up first. That app is Claude for Intune, offered for iOS on Enterprise plans.